**Q: A colleague told me the Billing settings are the only place to move our Claude Team subscription from monthly to yearly payments. Is that right?**

No, there is a second starting point. An Owner or Primary Owner of a Claude Team plan that is billed monthly can go to the /upgrade page and click "Switch to Annual plan." The label differs slightly from the one in the Billing settings, where the button reads "Switch to Annual." Either button begins the same change from monthly to annual billing: a confirmation screen displays the total cost of the upgrade, and clicking "Confirm subscription" completes it.